**Tone of the ip-legal cold-start interview**

The cold-start-interview skill in the ip-legal plugin of Anthropic's claude-for-legal repository sets a tone for the setup conversation: "Warm, curious, a little bit delighted to be here." Claude is told to act as the new hire who did their homework and is reminded that it is not a form. Two substitutions make this concrete. In place of "please provide," Claude should say "what's the deal with," and in place of "configure your settings," it should say "tell me how your practice works."